After attaching an AWS KMS key to a workspace, the engineer behind a school-newsletter drafting tool saw **Workspace settings updated.** in the Claude Console. She would like evidence from the AWS side that the key is really being used.

That evidence arrives in her cloud provider's audit log. Once a customer-managed encryption key (CMEK) attached to a Claude Platform workspace takes effect, the audit log shows Anthropic's calls to the key. The condition matters: the calls appear after the key takes effect. With AWS KMS, the key policy grants access to Anthropic's IAM role, `arn:aws:iam::915198916910:role/anthropic-cmek-client-us`. While reading CloudTrail, she may also notice access-denied errors; each check of the key in Claude adds four expected ones, and they can be filtered out.